A Claude API key saved in a local project folder can be published by accident if the file containing it is committed to source control. Public code repositories are a frequent place for keys to leak. For developers who store secrets locally with dotenv, preventing this takes one required step: list the `.env` files in the source control ignore file, which in git is `.gitignore`.